A learner who needs to work with images or PDFs through the Claude API, use citations or extended thinking, understand prompt caching and the rules that govern it, or use code execution with the Files API will find all of those subjects grouped together on Claude Academy. In the course "Building with the Claude API", they make up the module called "Features of Claude".